A freelance web developer named Tomás keeps two notes for Claude Code. One lists the coding style that his client expects everywhere. The other explains how to prepare release notes, which he does about once a month. He wants the first note present at all times and the second only when it matters.

The deciding difference is when each feature loads. In Claude Code, the CLAUDE.md file loads into every conversation, always. A skill, which is a set of task-specific instructions, loads on demand: its instructions join the conversation only when Claude matches a request to that skill.

Tomás puts the coding style in CLAUDE.md, so it is in context for every conversation. The release-notes procedure becomes a skill. It stays out of the way while he builds features and joins the conversation when Claude matches his request for release notes to it.